Dmitri oversees engineering governance at a telecom company. He wants a record of what an AI coding tool did and control over who may use it for what. His company also prefers to reach AI models through a large cloud provider's enterprise service.

Anthropic's Code Modernization Playbook speaks to both points in its guidance on choosing an agentic coding solution. It says comprehensive audit trails and role-based access controls, which grant permissions according to a person's role, maintain governance and compliance requirements. It also says integration with secure cloud enterprise AI deployments, including Amazon Bedrock and Google Vertex AI, provides flexibility while maintaining security standards. Dmitri's evaluation can thus check three things: the audit trail, the role-based controls, and whether the tool integrates with a deployment such as Amazon Bedrock or Google Vertex AI.